A `limited` environment in Claude Managed Agents (beta) checks the agent's declared MCP servers when a session is created. If a server's host is absent from `allowed_hosts`, creation fails with a 400 error. There are two ways past it: include the host in `allowed_hosts`, or set `allow_mcp_servers` to `true` in the environment's networking, which turns the check off. The second setting is `allowMcpServers` in Java, `allowMCPServers` in PHP, `AllowMcpServers` in C# and `AllowMCPServers` in Go.